**Adjusted explicitness scores in discover-brand**

Explicitness is the ranking factor in Brand Voice's discover-brand skill that favors materials defining brand voice outright over those that only demonstrate it. When no AUTHORITATIVE sources (official brand documentation) exist, the skill raises two of its scores, because conversational patterns then carry more prescriptive weight. "Inferred from conversational patterns" moves from 0.2 to 0.5, and "Implicit patterns in templates or examples" moves from 0.4 to 0.6. The remaining explicitness scores stay as they are. Brand Voice is a Tribe AI plugin for Claude Cowork.